**Any PSR-18 client is interchangeable, right? So Claude streaming in PHP should behave the same whichever one is installed?**

Streaming is where they differ. The Anthropic PHP SDK sends HTTP through PSR-18, the PHP standard interface for HTTP clients, and discovers whichever client is installed. Incremental streaming, however, needs a client that returns the response body piece by piece.

A buffering client holds the body until the response completes, so the `foreach` loop over `$client->messages->createStream(...)` gets every event in a single burst at the end. When Guzzle is the discovered client, the SDK configures it for streaming automatically. If you see the burst, install Guzzle or supply a streaming-capable PSR-18 client through the `streamingTransporter` request option.